**Estate plan and tax data for an advisor's brief**

A plan's structure, a signed status per document, a balance sheet, a prior-year tax look-back and the tax constants for that same year make up the estate and tax data gathered for a household's brief. The estate plan and the look-back both come from Wealth.com, the estate platform. The workflow that collects these items is estate-and-tax-brief, a skill for financial advisors in Anthropic's Claude for Financial Advisors plugin.